**Read-only figures or full settings: matching a need to a Console role on Claude Platform on AWS**

A finance analyst who only reads usage, cost, and rate limit information in the Claude Console needs less than a platform owner who works with every page and setting available for Claude Platform on AWS. For both people, IAM policies on their principal control what they see and manage on pages like **Credential vaults**, **Agents**, and **Workspaces**. The analyst's needs fit the **Developer** role, and the owner's call for **Admin**.